**Keeping an open pull request moving**

Daniel's pull request on GitLab is already open and his teammates are reviewing it. Every hour he refreshes the page, reads new comments, looks for red checks and pushes small corrections. Claude Code can take over that loop through `/steward`, a bundled skill whose form is `/steward [pr] [+bot]` and whose alias is `/ship:steward`.

Within the current session, Claude watches the open pull request and pushes fixes for review feedback and failing checks. It supports GitHub, GitLab, Bitbucket and Azure DevOps.

The related `/ship` skill reviews the change first and then watches. `/steward` skips that initial review, which suits Daniel because he only wants the watching and fixing. When he is finished, he ends the watch:

```
/steward stop
```